Retired teacher Graham opened a new chat in Claude in Chrome, the browser extension for paid subscribers, asked it to tidy his Google Drive, and was surprised to see it get to work without checking with him first.

The explanation is the mode. New chats often start in Auto mode, in which Claude may act without asking. For more control, Graham switches to "Manual", which appears as "Manually approve" in some menus. When Claude requests permission, he chooses "Allow once" instead of allowing the whole site. This setting has a limit that he should keep in mind: one approval can still cover several steps. For that reason, before any removal of duplicates he should check the flagged list, have Claude move files to the trash, and empty the trash himself.